**Splitting two outputs across adjacent messages does not work**

A developer has a progress note and a newer note for the same slow tool call and places them in two `user` messages, one directly after the other. The Claude API merges adjacent `user` messages, which leaves both notes together. What actually separates two results for one call is a response from Claude in between. Async tools, the feature that lets a custom tool call be marked running and answered later, therefore allow one result for each call per message.